`$.model.complete` and `$.model.stream`, two calls available to mods in Claude Code, gained messages, tools and a `from` option in version 2.1.339. The `from` option continues a conversation from its cached prefix. Mod authors should also note a runtime change in that release: a mod's own code runs without a JIT (just-in-time compiler), so heavy computation takes longer.